# MCP Apps as a developing extension

The Model Context Protocol (MCP) has an extension called MCP Apps, which lets developers build interactive UI applications. An MCP App combines two MCP primitives, tools and resources: when a tool is called, a host that supports the extension fetches the UI resource and renders it. Claude on the web and Claude Desktop both support MCP Apps.

The extension is being actively developed. Two places are useful to anyone who wants to understand how it is defined and where it is heading.

The first is the technical specification. Its intended readers are implementers, and it lives in the `modelcontextprotocol/ext-apps` repository on GitHub at the path `specification/2026-01-26/apps.mdx`. The full address is https://github.com/modelcontextprotocol/ext-apps/blob/main/specification/2026-01-26/apps.mdx.

The second is GitHub Discussions for the same repository, at https://github.com/modelcontextprotocol/ext-apps/discussions. Broader conversations about the direction of the extension happen there. Discussions has a different job from the repository's issue tracker, which receives specific problems and ideas for improvements.

Consider an engineer who implements MCP Apps and reads the specification for the technical definition. Along the way she forms a view on how the extension as a whole should evolve, and she takes that view to GitHub Discussions. Had she hit a specific problem, or thought of one particular improvement, she would have opened an issue in the `ext-apps` tracker.